**Q: How many pods should the new Helm install get when it runs next to a default install during a Claude Enterprise MCP tunnel certificate option change?**

One. Set the second install's `gateway.replicaCount` to `1`. A default install has two tunnel clients, and all installs together must total at most three tunnel clients (pods and hosts), or one can be refused. Two plus one lands exactly on three.

With a different starting layout, pick whatever count keeps the total at three or fewer. The low value can be temporary. As the optional last step, after the first install has been removed, you can raise the second install's `gateway.replicaCount` to the value that the first install had and apply the change.